# Worked example: scoping a charting connector

A company that sells a charting product wants Claude users to reach it through an MCP connector, a server exposing tools that Claude can call, listed in Anthropic's connector directory. The team drafts five features and compares each with the review criteria.

**Build a bar chart from a saved dataset.** This stays. Design tools that output diagrams, charts or UI mockups are allowed in the directory.

**Generate a cover illustration with an AI image model.** The team cuts it. Connectors that generate images, video or audio through AI models aren't accepted.

**Pay a freelance designer from the chat.** This goes too, since the directory doesn't take connectors that transfer money, cryptocurrency or other financial assets.

**Suggest charts by reading the user's earlier chats with Claude.** The team drops it, because a connector may not query Claude's memory, chat history, conversation summaries or user files. The remaining tools are trimmed so that they collect only the conversation data their function needs, such as a dataset name and a chart type.

**Summarize a dataset.** The feature stays, with a change. The prototype returned every row, and a response has to be reasonably sized for the task, so a summary request can't be answered with a full database dump. The tool now returns a row count and column totals.

One architectural check remains. A directory server must call the author's own first-party APIs or APIs the author legitimately proxies, and its domain should match the author's service. Both surviving tools call the company's own charting API, and the team hosts the MCP server on the product's domain.